**Glossary: four prompt caching terms for the Claude API in Go**

**Cache marker.** In the Claude Go SDK (`github.com/anthropics/anthropic-sdk-go/v2`), a prompt cache marker is a `CacheControl` value. The common place for it is the system prompt. `System` is typed `[]TextBlockParam`, so it holds a list of blocks, and a marker on the last of them caches the tools and the system prompt together.

```go
System: []anthropic.TextBlockParam{{
    Text:         longSystemPrompt,
    CacheControl: anthropic.NewCacheControlEphemeralParam(),
}},
```

**Placement.** A marker can be positioned by hand or by auto-placement. Manual placement means setting `CacheControl` on a block that the developer picks, as the snippet above does. For auto-placement, `MessageNewParams` has its own top-level `CacheControl` field, which puts the marker on the last cacheable block of the request.

**TTL.** The time to live is how long a cached prompt lasts, and the `CacheControl` value decides it. `anthropic.NewCacheControlEphemeralParam()` yields the default of 5 minutes. One hour takes a struct literal with the `TTL` field filled in:

```go
anthropic.CacheControlEphemeralParam{TTL: anthropic.CacheControlEphemeralTTLTTL1h}
```

The constant's name really does contain `TTL` twice.

**Hit.** Whether the cache served a request is read from the response. The usage object has two fields for the purpose, `resp.Usage.CacheCreationInputTokens` and `resp.Usage.CacheReadInputTokens`, and a Go program verifies hits by inspecting them after `client.Messages.New` returns:

```go
fmt.Println("created:", resp.Usage.CacheCreationInputTokens)
fmt.Println("read:", resp.Usage.CacheReadInputTokens)
```